**Can a compliance credential download a plugin's files?**

Yes. Downloading the files of one plugin version is among the things a Claude Enterprise Compliance Access Key can do. The same key can enumerate a plugin's versions or fetch a single one, see the plugin's installation settings and its shares, list or fetch plugins themselves, and list or fetch plugin marketplaces. Two conditions apply: the Compliance API has to be on, and the key needs the `read:compliance_org_data` scope. These operations are the read endpoints of the Plugins API in the Admin API.